Rubric criteria in a Claude Managed Agents (beta) outcome are scored one at a time, each independently of the others. The `rubric` is the Markdown that a separate grader applies to every iteration of the agent's artifact. Because of this scoring method, vague criteria produce noisy revision loops. "data looks good" is such a criterion. An explicit, gradeable replacement goes into the `user.define_outcome` event like this:

```json
"rubric": {"type": "text", "content": "- CSV has a numeric `price` column"}
```